**The 64-character limit for MCP connector tools**

Sixty-four characters is the ceiling to remember when naming things in an MCP server bound for Anthropic's connector directory. An author who splits a broad tool into several specific ones, or who writes long descriptive identifiers, should count characters before submitting and shorten anything longer than that. The limit of 64 applies to the tool name, for each tool that the connector offers to Claude.